**I've found the `Terminating` pod for my session on self-hosted Claude Managed Agents. How do I actually make the code in it stop?**

Kill the processes from inside the pod's `worker` container, and do it for each pod of your session. Put the real pod name in place of `cma-sandbox-x7k2p`:

```bash
kubectl -n cma exec cma-sandbox-x7k2p -c worker -- \
  /bin/sh -c 'kill -KILL -1'
```

Double-check the target, because running this in a pod of some other session ends that session's work. Then list the pods again:

```bash
kubectl -n cma get pods -l anthropic.com/role=sandbox -o wide
```

Look at the status rather than the name alone. A new pod can reuse the name, and what you need is for `Terminating` to be gone. Afterward, force-stop the session's work item (its entry in the environment's queue) and revoke and replace the credentials the sandbox could read.